The task budget, a beta Claude API control that shows supported models a token allowance for pacing, belongs on a task's first request and should not be altered afterward. A change partway through the task invalidates the prompt cache. Different budget values can still be tested, but each task keeps the value it started with.